Keyword work in a paid search account includes researching keywords, handling match types, harvesting search terms that show high intent, and pruning negative keywords that drain budget. One plugin listing on the Claude marketplace says its product does all of these for campaigns on Google Ads and Microsoft Advertising (Bing Ads). That product is Adspirer Search Ads.